**What are my options for drift on Claude Tag resources: block manual edits, or tolerate them?**

Both are possible. The drift comes from edits in claude.ai or Slack, which the next Terraform apply otherwise reverts for `enabled`, `instructions`, `model`, `environment_id` and `guest_policy`.

To block edits, ask an organization owner to turn on Claude Tag read-only mode. It stops most such changes, though not all, and the Terraform provider can still do its work.

To tolerate edits to a particular setting, name it in the resource's `lifecycle` block:

```hcl
lifecycle {
  ignore_changes = [settings.instructions]
}
```

That line does nothing on the resource's first apply, which still clears a setting that you left out. The Claude Tag API is a beta, available only to Claude Enterprise organizations.